Credit Metric Formatting, a table in the formatting reference of the 3-statement-model skill in Anthropic's anthropics/financial-services repository, governs how credit figures look in a model. Leverage multiples show 1 decimal with an "x" suffix, as in 2.5x. Percentages show 1 decimal with a "%" suffix. A negative Net Debt goes in parentheses, which indicates a net cash position. The block of metrics carries a bold header reading "CREDIT METRICS" and is set off by a thin border above it.